**Locating a runner's cgroup directory on cgroup v1 or v2**

The cgroup directory of a Claude Code self-hosted runner (a Team and Enterprise public beta for running cloud sessions in your network) is a fixed prefix plus a path specific to the runner. On cgroup v1 the prefix is `/sys/fs/cgroup/pids`, and on cgroup v2 it is `/sys/fs/cgroup`. Both the version and the path come from `/proc/<pid>/cgroup`. A line with `:pids:` in it signals v1, and the path follows that marker; a single line beginning `0::` signals v2, with the path after `0::`. Look up the process ID from the host, with `ps` for instance, and not from within the container.